**Public documentation for a directory connector**

Public documentation is a required part of submitting an MCP connector to Anthropic's directory, and its deadline is the connector's publish date. The format can be modest: a blog post or a help-center article is sufficient. The docs don't need to be public while the connector is being reviewed, since the author can share them privately with Anthropic during that period.